**Q: Knowing how many prospects each gift level requires is useful, but I don't want to work out by hand where we come up short. Can Claude point to the weak spots?**

It can if you ask. Add "flag where I'm thin" (or "flag the tiers where I'm probably thin") to your gift pyramid prompt in the Claude app. A gift pyramid splits a campaign goal into tiers of gifts, and without that phrase you may get just the gift counts and requirements. With it, Claude does the comparison against a typical prospect pipeline and calls out the gap. In one $2M example, the pyramid marked the top four tiers as either Thin or Watch, with notes explaining why the $200K and $140K tiers were flagged Thin.